"Can it just tell me what I owe and send it in?" asks a wedding photographer who would like to skip her accountant this year. The tax-prep skill in Anthropic's small-business plugin is not built for that. It tells Claude not to give tax advice and never to file anything. What it produces, whether a quarterly estimated payment or a year-end 1099-NEC list with an accountant packet, is prep material for a CPA, and each output says so in its header. The required opening line is "Prepared for review by your accountant — not tax advice." The rule on filing has no exception; the skill's words are "Do not file anything, ever." The photographer can have the materials prepared from her closed books, and they then go to her accountant for review.